**Making one ad from a product page with the QuickDesign CLI**

To produce a single concept ad from a product URL, a QuickDesign CLI user needs a concept slug, and the list of slugs comes from `ad-creator concepts [--human]`. Product details (name, images, features and audience) can be extracted from the page with `ad-creator analyze <product-url>`. The ad itself is made by an async job that takes the URL and the chosen slug:

```
generate --product-url --concept <slug> [--brand-kit] [--wait] [-o path]
```

All three commands belong to Smart Ad Creator, which the CLI exposes under the group name `ad-creator`.